One row per employee seemed natural to the developer of a museum's staff-development tracker, until a curator turned up with three different Claude courses and the table had room for only one.

The unit to model is the enrollment. Claude Academy (academy.claude.com) is Anthropic's site of courses on using Claude, and an enrollment is one member's record in one course. The curator therefore has three enrollments, and a course that ten members took accounts for ten. In Admin API responses, each is an object whose `type` is `academy_enrollment`, with its own `id`, an `actor` for the member and a `course_id` for the course.

The tracker should store one row per enrollment, keyed by `id`. Listing them requires a Claude Enterprise organization without HIPAA readiness enabled and an Enterprise Admin API key with the `read:academy` scope.